**Pointing Claude Desktop at an SSH program under `%LOCALAPPDATA%\`**

Anyone able to swap out a program stored under `%LOCALAPPDATA%\` on Windows could view SSH passwords and bypass `sshHostAllowlist`, which is the risk of running Claude Desktop's SSH client from there. Such a path is accepted when Claude isn't running as administrator, `sshTransport: system-openssh` is in effect, and the path comes from machine-wide HKLM policy. Version v4.4212.0 allowed this on 2026-10-29 through the third-party (3P) beta setting `sshClientPath`.